Hana's nightly job inventories saved agent memory for a retail chain on Amazon Bedrock. She knows there are about 85 entries, yet her first request brings back exactly 20.

Twenty is the default page size of List Memory Stores (Amazon Bedrock), a beta endpoint of the Claude API that lists memory stores, the Managed Agents resources that attach to sessions. The optional `limit` query parameter sets the maximum number of stores returned per page. Its default is 20 and its maximum is 100, so Hana can raise it to the ceiling:

```http
GET /anthropic/v1/memory_stores?limit=100
```

The cap applies to each page, not to the whole collection. Once the chain has more than 100 stores, the job needs to read `next_page` from each response and pass it as the `page` query parameter until `next_page` is `null`. A smaller value, such as `limit=5`, suits a dashboard tile of the newest stores.